**The `content` of a `tool_result` in the PTC tutorial**

The `content` value of each `tool_result` block is a string in the Claude Cookbook's Python tutorial on programmatic tool calling (PTC), published November 24, 2025. PTC is the Claude API beta (`advanced-tool-use-2025-11-20`) that lets Claude's code call tools from the code execution environment. The client builds the string from the tool's return value in one of three ways. A non-empty list whose first item is a string is joined with newlines, any other dict or list is serialized to JSON, and everything else passes through `str`.

```python
if isinstance(result, list) and result and isinstance(result[0], str):
    content = "\n".join(result)
elif isinstance(result, (dict, list)):
    content = json.dumps(result)
else:
    content = str(result)
```